**Q: Which competitors get the deepest research in asset-comps?**

Those at threat Level 1, which Anthropic's asset-comps skill (anthropics/life-sciences repository) calls direct threats that must be researched exhaustively. Level 1 includes:

- Still-active programs on the subject drug's target, at any stage
- Target-specific standard of care, meaning marketed competitors with the same mechanism
- Phase III programs, and programs under regulatory review, in the indication
- Same target or mechanism class programs ahead of the subject asset
- Drugs approved in the indication and in current use that a patient could get instead, whatever their mechanism

Two rules qualify that last group. Approved biosimilars and generics are counted with their originator, not separately. Older generics that patients usually try first are left out of Level 1 unless they share the subject asset's target or mechanism.